**I'm new to the claude-for-legal employment plugin and curious what the investigation log looks like on day one. What does it record?**

The `log.yaml` template in the employment-legal plugin's internal-investigation skill opens with the work-product header taken from the plugin config, which differs by user role. The fields follow:

```yaml
# [WORK-PRODUCT HEADER — per plugin config ## Outputs — differs by role; see `## Who's using this`]
matter: "[matter name]"
matter_slug: "[slug]"
opened: "[ISO date]"
attorney_directed: [true/false]
allegation: "[plain-language summary]"
complainant: "[name/role or anonymous]"
respondent: "[name/role]"
conduct_timeframe: "[approximate dates]"
investigation_type: "[HR/financial/executive/whistleblower/other]"
status: open
last_updated: "[ISO date]"

issues:
  - "[Issue 1 — derived from allegation, e.g. 'alleged hostile work environment']"
  - "[Issue 2 if applicable]"

entries: []

evidentiary_gaps: []
```

The `issues` list is derived from the allegation, while `entries` and `evidentiary_gaps` begin empty. A complainant can be recorded as anonymous.